"Evals for AI Agents: How to Get the Most Out of Every New Model" is the title of a webinar in the Claude Startup Webinars series. The series page on claude.com listed it for November 9, 2026. Claude Startup Webinars consists of live monthly sessions for Claude Startups members, and evals are one of the topics that the series description names.